New commits on a GitHub branch do not reach a Claude API skill that was referenced by its GitHub URL, no matter how often `ant apply` runs with its usual options. The `ant` CLI holds that skill at the commit written in the lockfile, `claude-lock.json`. When you do want the branch's newer content, ask the command to resolve those URL references again by adding the `--upgrade` flag.